**What safety and driver-hours information can I review through Claude if I add the Samsara MCP plugin?**

Three groups of information are available for review through Samsara MCP, the plugin that connects Claude to your Samsara account. On the safety side, you can review safety events, scores and trends. For hours of service, both status and logs are covered. The third group is driver vehicle inspection reports, abbreviated DVIRs. A fleet manager might ask Claude how safety scores are trending, then move to a driver's hours of service logs or the DVIRs, all based on live Samsara data.